`https://bedrock-mantle.$AWS_REGION.api.aws/anthropic/v1/messages` is the URL of the Claude Messages API on Amazon Bedrock, with the AWS region filled in for `$AWS_REGION`. Requests there use a model ID with an `anthropic.` prefix, such as `anthropic.claude-opus-5-5` in place of `claude-opus-5-5`. In Anthropic's beta example, every other part of the request body matches the Claude API version.

```json
{
  "max_tokens": 1024,
  "messages": [{"content": "Hello, world", "role": "user"}],
  "model": "anthropic.claude-opus-5-5",
  "stream": false
}
```